**Q: I'm estimating the work for a wrapper around Zoom Clips. How many endpoints are we talking about, and how are they grouped?**

The Clips reference in the partner-built Zoom plugin for Claude lists 13 endpoint operations for the Zoom Clips API. They use 11 path templates and fall under 7 tags, the labels that group related operations:

| Tag | Operations |
|---|---|
| Clips | 3 |
| Collaborator | 1 |
| Comment | 2 |
| Download | 1 |
| Single | 1 |
| Transfer | 2 |
| Upload | 3 |

Operations outnumber path templates because two paths each accept two methods. Both `/clips/{clipId}` and `/clips/{clipId}/collaborators` appear once with GET and once with DELETE.